**If each eval prompt for my Claude app runs three times and passes twice, do I log that as pass or fail?**

Neither. Once you run more than one rep (a repeat of the same prompt), record the result as "k of N reps passed". Your case goes down as "2 of 3 reps passed".

Reps exist because model outputs vary from run to run, and repeating each prompt tightens the estimate of the score. They're most worthwhile on a small set, or whenever the budget has room. Choose the count deliberately rather than letting it default in either direction. Note that reps tighten only the noise they re-sample, so an artifact built once and reused across reps keeps its build variance.